Versori Skills, a plugin that Versori lists in the Claude marketplace, gives Claude five capabilities for data integration work, according to Versori's listing. Claude can bootstrap projects, and it can configure systems and connections. It can also generate type-safe TypeScript workflows, run local validation via Deno, and deploy to production. These capabilities apply to integrations built with the Versori platform and the versori-run SDK.